**Q: Checking my understanding of `media_type` in the Zoom RTMS handshake: it's a bitmask, so 5 gets me audio and screen share together?**

Correct. The RTMS troubleshooting guide in the partner-built Zoom Plugin for Claude describes `media_type` as a bitmask, a single number that selects which kinds of media you request. AUDIO is 1, VIDEO is 2 and DESKSHARE, which is screen share, is 4. Audio plus screen share is therefore 5. The guide shows these values:

```javascript
media_type: 1   // Just audio
media_type: 4   // Just screen share
media_type: 5   // Audio + screen share
media_type: 9   // Audio + Transcript
media_type: 32  // All media
```

Use 9 for audio with transcript, and 32 to request all media.